**Q: Before I scope this project, am I right that Zoom's Quality Management API is pretty small, something like half a dozen endpoints?**

Yes. The Quality Management reference in the Zoom plugin (part of Anthropic's knowledge-work-plugins repository) counts 6 endpoint operations over 5 path templates. They fall under 2 tags, Evaluations and Interactions, with 3 operations each. The operation count is one higher than the path count because `/qm/interactions` serves both a GET and a POST. Every path starts with `/qm/`:

```
/qm/automated_evaluations
/qm/evaluation
/qm/evaluation/{evaluationId}
/qm/interactions
/qm/interactions/{interactionId}
```

The first three paths belong to Evaluations and the last two to Interactions.